Running Claude Sonnet 5.6 or Claude Opus 5.6 on AWS, with turns that need more output than one request allows, narrows the platform choice to one. Amazon Bedrock doesn't list either model for pausing and continuing a turn, and Amazon Bedrock (bedrock-runtime) doesn't either. Both models are listed on Claude Platform on AWS, where the Messages API offers this behavior as Resumable Messages, currently in beta.